Spreadsheet formulas get checked for mistakes in a Mac budgeting tool, and three contributors have each set their own reasoning hint on their own calls. The maintainer wants one setting that every call obeys, whatever the individual call asks for.

The `fixedEffort:` argument in Claude for Foundation Models, the beta Swift package for Apple's Foundation Models framework on the OS 27 betas, pins a single Claude effort level for all requests. It takes precedence over the framework's per-request reasoning hints, so the scattered settings no longer decide.

```swift
ClaudeLanguageModel(name: .opus5_5, auth: auth, fixedEffort: .xhigh)
```

The pinned level has to be one the chosen model accepts. There are five levels: `low`, `medium`, `high`, `xhigh` and `max`. Each `ClaudeModel` declares which of them its model takes, and some models don't accept effort at all, so check before changing models.